**Webhooks alone miss calls in async tools sessions**

Webhooks are not enough to serve a Claude Managed Agents session that was created with async tools, the setting under which the agent keeps working while calls run. The session stays `running` while anything else can continue, so `session.status_idled` might never be delivered for a call that waits on the client. A webhook-based client needs one of two additions: it keeps an event stream open, or it also lists the events of sessions whose status is `running`.